`file`, `github_repository` and `memory_store` are the three resource types that a Claude Managed Agents (beta) session accepts. A `file` resource mounts an uploaded file, and one session holds at most 999 of them. A `github_repository` resource attaches a GitHub repository, and more than one repository per session is supported. A `memory_store` resource supplies persistent memory that carries across sessions, with a maximum of 8 per session. All three are resolved while the session is being created.